A leading `/` in Claude Code doesn't always mark a command. Two kinds of prompt that begin with `/` go to Claude as normal messages. In one, the first word after the `/` starts with punctuation, as in `/--`, the sequence that opens a doc comment in Lean. In the other, the first word is a path, such as `/var/log/syslog`. Claude Code doesn't treat either kind as a command.